`items.delivery_health.traces`, in the `anthropic_telemetry_destinations` data source of the Anthropic Terraform provider, holds the most recent results of delivering spans to a telemetry destination. It has three read-only String fields. `last_error` describes the most recent failed delivery and is null if no delivery has failed yet. `last_error_at` is the time of that failure and is null until a delivery first fails. `last_success_at` is the time of the most recent successful delivery and is null if none has succeeded yet.